**We've already built a column set for one review with `/corporate-legal:tabular-review`. I assume I can reuse it instead of rebuilding it when more contracts arrive?**

Yes. The `/corporate-legal:tabular-review` command, from the `corporate-legal` plugin in Anthropic's `anthropics/claude-for-legal` repository, accepts `--schema <path>`. That option uses an existing schema file, the typed definition of the review's columns, instead of building a new one. It is useful for re-runs and incremental additions:

```
/corporate-legal:tabular-review --schema .review-schema.yaml --docs ./vdr/02-Contracts/
```

When you have no schema yet, `--template <name>` starts from a template kept in `references/`. The template currently available is `ma-diligence`:

```
/corporate-legal:tabular-review --template ma-diligence
```